**Q: How does the fraud-detection skill avoid proposing a detector it already has, or one that depends on data nobody can get hold of?**

Two of the five scrutiny gates in the propose-detectors step of the anthropics/healthcare fraud-detection skill address those cases. Gate 4, non-duplication, requires that the pattern not already be covered by the 22 existing detectors, D1-D22, and this is checked against the headers of the `scripts/dNN-*.js` files. Gate 5, reference availability, concerns the table that the candidate cites. That gate is passed in either of two ways: the table is in `reference.duckdb`, or `REFERENCE-DATA.md` says where to fetch it. A candidate has to pass these two and the other three gates to be proposed as a deterministic detector.